"Unified Claude experience" is the name for chat and Cowork brought together. On Claude Enterprise, a customer-managed encryption key (CMEK) encrypts its chats on three surfaces: the web, Claude Desktop, and the mobile apps. CMEK also turns off OpenTelemetry export from Cowork sessions in the cloud, and in the unified experience that includes the part of a chat that runs in the cloud.